The receptionist at a veterinary clinic has one button for when the appointment-reminder script stops: it sends `claude-opus-5-6` the words "Can you fix my code?" The developer knows which script crashed and how, but none of that reaches the request.

The request includes the text editor tool, which lets Claude view and modify files. Prompts for it should be specific about which files to examine or which issue to address, since clear context helps Claude identify the right files and make appropriate changes. "Can you fix my code?" is less helpful than "There's a syntax error in my primes.py file that prevents it from running. Can you fix it?" The clinic's version in Python follows that pattern:

```python
client = anthropic.Anthropic()

response = client.messages.create(
    model="claude-opus-5-6",
    max_tokens=1024,
    tools=[{"type": "text_editor_20250728", "name": "str_replace_based_edit_tool"}],
    messages=[{
        "role": "user",
        "content": "There's a syntax error in my reminders.py file that prevents it from running. Can you fix it?",
    }],
)
```